Picture a payroll-spreadsheet importer written in Java whose maintainer wants Claude to fix parsing bugs. The job lives entirely in the project's own code, so browsing is unnecessary, and the maintainer wants a chance to approve actions along the way.

Both wishes fit into one agent toolset in Claude Managed Agents (beta). The `auto` permission policy, available from Java SDK 2.63.0, lets a tool call pause for approval, and two config entries switch off `web_fetch` and `web_search`:

```java
BetaManagedAgentsAgentToolset20260401Params.builder()
    .defaultConfig(BetaManagedAgentsAgentToolsetDefaultConfigParams.builder()
        .permissionPolicy(BetaManagedAgentsAutoPolicy.builder().build())
        .build())
    .addConfig(BetaManagedAgentsWebFetchToolConfigParams.builder().enabled(false).build())
    .addConfig(BetaManagedAgentsWebSearchToolConfigParams.builder().enabled(false).build())
    .build()
```

The result is passed to `.addTool(...)` on `AgentCreateParams.builder()`. Paused calls are answered by the code that streams session events: `deny` when nobody is watching, and never a blanket `allow`.